After an API update, a maintainer gets a report that a new value goes missing from the message assembled during streaming. She patches one class and is about to open a pull request.

In anthropics/anthropic-sdk-typescript there are two places to look. `MessageStream` and `BetaMessageStream` are the accumulators for streamed messages, and they are parallel. The repository's CLAUDE.md lists two common mistakes that apply here: dropping a new `message_delta` field, and fixing one stream and not the other. She should therefore handle the field in both classes. The tests meant to catch a dropped field are the `Record<keyof …, true>` constants in `tests/api-resources/MessageStream.test.ts` and `tests/api-resources/BetaMessageStream.test.ts`.

If her change adds a failure path, one more rule applies: a stream error is reported only through `#handleError`.